**Q: I'm designing a chat UI on Claude with Amazon Bedrock. I figured I'd just wait for the whole reply and show a spinner. Is streaming really worth the bother?**

For a chat interface, choose streaming with `converse_stream` over waiting for the entire response. Streaming means that pieces of text are sent back as soon as Claude produces them. With the spinner approach, the user submits a message and may wait 10-30 seconds for the complete reply. With `converse_stream`, the experience changes from "submit and wait" to "submit and watch the response appear." Users see the reply growing on screen, which makes the application feel much more responsive and engaging. It also matches what chat users expect, which is to see a response begin immediately.